## Decision Guide: Inspecting, Changing or Retiring One Item in a Claude API Organization

The Claude API's Organization endpoints use different methods for taking something out of use, depending on the resource. This guide covers federation issuers, federation rules, a rule's workspaces, and invites.

**If the item is a federation issuer,** look at it with `GET /v1/organizations/federation_issuers/{federation_issuer_id}` and change it with `POST` to that path. To retire it, archive it with `POST /v1/organizations/federation_issuers/{federation_issuer_id}/archive`.

**If the item is a federation rule,** the pattern is identical under another path. `GET /v1/organizations/federation_rules/{federation_rule_id}` fetches the rule, `POST` to that path updates it, and `POST /v1/organizations/federation_rules/{federation_rule_id}/archive` archives it.

**If only one workspace should come off a rule,** use the workspace endpoints. `GET /v1/organizations/federation_rules/{federation_rule_id}/workspaces` shows the rule's workspaces, and `DELETE /v1/organizations/federation_rules/{federation_rule_id}/workspaces/{workspace_id}` removes one. Adding a workspace is a `POST` to the path used for listing.

**If the item is an invite,** `GET /v1/organizations/invites/{invite_id}` retrieves it by ID. `DELETE /v1/organizations/invites/{invite_id}` deletes it, and that operation is for a pending invite.

| Item | Action | Method |
|---|---|---|
| Federation issuer | Archive | `POST` to `/archive` |
| Federation rule | Archive | `POST` to `/archive` |
| Workspace on a rule | Remove | `DELETE` |
| Pending invite | Delete | `DELETE` |

Before calling any issuer, rule or rule workspace endpoint, check the credential. Those endpoints do not accept Admin API keys. They require an OAuth access token scoped to `org:admin`, which comes from `ant auth login --scope org:admin` or from a workload identity federation rule.